**Learning what the virtual machine reports about a sensor install**

Claude's virtual machine reports on an EDR sensor's install, and an organization running Claude Desktop on third-party (3P) can have those reports arrive in its own OpenTelemetry collector. They travel through the app's OpenTelemetry export, which works independently of what the app sends to Anthropic. In that export, the reports are known as EDR install events.